`managed-agents-2026-04-01` is the beta header under which event deltas for Claude Managed Agents are offered. Event deltas let a client show an agent's response text as a live preview during generation. The feature has beta status on each of four platforms: the Claude API, Amazon Bedrock, Claude Platform on AWS, and Claude Models on Google Cloud (Anthropic managed). The header's value carries the Managed Agents name and the date 2026-04-01.